An operations lead at a logistics firm wants a small assistant inside her team's Zoom chats that answers commands and offers clickable choices, and she would like a full example to follow from an empty folder.

The Zoom plugin has one. It is a partner-built Claude plugin in the anthropics/knowledge-work-plugins GitHub repository, made for planning, building and debugging Zoom integrations. Its team-chat skill includes an example guide titled "Chatbot Setup - Complete Working Example", stored at `partner-built/zoom-plugin/skills/team-chat/examples/chatbot-setup.md`.

The guide walks through building an interactive Zoom chatbot from scratch in Node.js, and it describes its own code as complete and production-ready. It proceeds in numbered steps: initialize the project, install dependencies, create the `.env` file, write the utility files for authentication, validation and messaging, and then create the webhook handler.